**How to request the one-hour prompt cache through a Claude apps gateway**

Claude Code's prompt cache TTL, the time that a cache entry lasts, defaults to five minutes. A Claude apps gateway policy can request one hour instead.

1. **Check versions.** The keys need Claude Code v2.1.242 or later on the gateway server and on clients.
2. **Check upstreams.** Continue only if your upstreams offer the one-hour TTL for every model the gateway serves. When an upstream rejects the TTL, the request fails, and neither the gateway nor Claude Code retries it with the five-minute TTL. For Amazon Bedrock, check its supported models, regions, and limits.
3. **Edit the policy's existing block.** That block is keyed `code`, `cli`, or `settings`. The last is the name that `cli` had in earlier releases, which the gateway still accepts as an alias. New deployments should use `code`.

```yaml
managed:
  policies:
    - match: {}
      cli:
        promptCacheTtl: 1h
        subagentPromptCacheTtl: 1h
```

`promptCacheTtl` covers the main conversation. `subagentPromptCacheTtl` is optional and covers subagents, workflows, and background requests.

4. **Restart the gateway.**
5. **Confirm `promptCacheTtl`.** Sign in to the gateway as a user whom the policy matches and check which TTL your cache writes used. Repeat the check with `--model` for each model the gateway serves.

Account for the price as well. A one-hour cache write costs more than a five-minute write, and the gateway's spend limits count that higher rate only when the gateway server runs v2.1.286 or later.